**Isn't `jwks` just a URL string on a federation issuer?**

I typed it as a string in my model of the Claude API's `BetaFederationIssuer` object. Is that right?

**Answer:** In the example response for the beta Get Federation Issuer endpoint, which returns a registered external OIDC identity provider, `jwks` is an object. It has `type` `"discovery"` alongside `ca_cert_pem` and `discovery_base`:

```json
"jwks": {
  "type": "discovery",
  "ca_cert_pem": "ca_cert_pem",
  "discovery_base": "discovery_base"
}
```

To see your own issuer's value, call `GET /v1/organizations/federation_issuers/{federation_issuer_id}` with an OAuth access token that has the `org:admin` scope. Admin API keys aren't accepted.